**Repeated 404s in one async-tool conversation**

A conversation with async tools can hit `thread_not_found` (HTTP 404) several times, even after it has been moved into a fresh message thread. There are two reasons in this Claude Messages API beta, which uses the header `message-threads-2026-08-12`. A replacement thread is as short-lived as the original, and some threads answer every request holding a subsequent result with that same error. Keep the error handling active after a replay, the name for resending your full copy with `"thread": {"type": "create"}`.